A dog-training school's PHP site answers owners' questions from its lesson handouts. The current code is a home-made `while` loop that sends a request, spots tool calls, runs the handout search and rebuilds the message list each time.

The PHP SDK's tool runner (beta) takes over that work: it runs tools when Claude calls them, handles the request/response cycle and manages conversation state. It is created with named arguments and iterated with `foreach`. Below, the model is Claude Opus 5.6 (`claude-opus-5-6`) and `$searchDocuments` is the school's search tool:

```php
$client = new Client();

$runner = $client->beta->messages->toolRunner(
    maxTokens: 1024,
    messages: [
        ['role' => 'user', 'content' => 'Search the handouts for leash pulling.'],
    ],
    model: Model::CLAUDE_OPUS_5_6,
    tools: [$searchDocuments],
);

foreach ($runner as $message) {
    // Use $message->content here.
}
```

A manual loop remains the better choice when an app needs human-in-the-loop approval, custom logging or conditional execution.